**Per-item misses with `--transform`**

`--transform` is lenient when `ant`, the Claude API's CLI, runs its GJSON path against each item of a list or a stream. An item with no match is printed whole, and the command carries on without failing.

```bash
ant models list --transform no_such_field --format jsonl
```

Here the path matches no model, so complete model objects appear. The leniency covers per-item evaluation only. A miss against a response body, from a single-resource command or a list with `--format raw`, exits with code 1.